A freelance developer has a customer whose Model Context Protocol (MCP) server reads folder hints from the client, borrows the client's model and sends log lines over the connection. The customer asks whether upgrading to a newer protocol version will switch these off overnight.

It will not. These are MCP Roots, Sampling and Logging, and SEP-2577, a Final proposal created on 2026-04-14, set their schedule. Deprecation starts in the specification version that includes SEP-2577, which the proposal expected in June 2026. The three features remain fully functional in every specification version released within one year of that version's release.

The freelancer can tell the customer that versions inside this one-year window still support the features, and can schedule migration work alongside. June 2026 was an expectation, so the current MCP specification and its changelog are the place to confirm actual requirements.